**Comparing two companies whose data is in separate indexes**

Some questions need facts from more than one document. "Compare and contrast the revenue growth of Uber and Lyft in 2021, then give an analysis" is such a case, since each company's 10-K filing has its own index and retrieval tool. The Claude Cookbook's LlamaIndex notebook from March 2, 2024 ran it through a Python agent configured with Claude Opus 5.5 (`claude-opus-5-5`). Two tool calls followed in sequence, and their results were joined into one comparison plus analysis. The `ReActAgent` doing this used the `lyft_10k` tool, then the `uber_10k` tool.